# A conversation about a gateway that stopped receiving its token

**Developer:** Our services reach the Claude API through a gateway. We export `ANTHROPIC_AUTH_TOKEN` for the gateway and `ANTHROPIC_API_KEY` for the API, and pass nothing in code. Since upgrading the Anthropic SDKs to C# v13, Go v2 and Java v3, the gateway doesn't get its token.

**Colleague:** Your setup relied on C# v12, Go v1 and Java v2 sending key and token together in separate headers. The versions for API version `2026-10-21` hold a single credential. With none in code, the C# and Go clients and Java's `fromEnv()` check `ANTHROPIC_API_KEY`, `ANTHROPIC_AUTH_TOKEN`, `ANTHROPIC_PROFILE`, the workload identity federation variables and the active profile on disk, in that order, and stop at the first match. Your key comes first.

**Developer:** Was there any notice?

**Colleague:** One warning when both variables are set: on stderr in C#, logged in Go, on `System.err` in Java.

**Developer:** How do we send both again?

**Colleague:** Add the key as an `X-Api-Key` header yourself. In C#, keep `AuthToken` and set `X-Api-Key` through `ExtraHeaders`. In Go, pair the token option with a header option:

```go
client := anthropic.NewClient(
	option.WithAuthToken(gatewayToken),
	option.WithHeader("X-Api-Key", apiKey),
)
```

In Java, write both headers on the builder:

```java
AnthropicClient client = AnthropicOkHttpClient.builder()
    .putHeader("Authorization", "Bearer " + gatewayToken)
    .putHeader("X-Api-Key", apiKey)
    .build();
```

**Developer:** Does the gateway change too?

**Colleague:** It must remove its `Authorization` header before it forwards the request. The Claude API expects one credential per request, so only the key should arrive there.